Anthropic skills are built-in skills available to all Claude users. They include enhanced Excel spreadsheet creation and manipulation, professional Word document creation, PowerPoint presentation generation, and PDF creation and processing. With Code execution and file creation turned on, Claude uses them automatically when they are relevant, deciding from your request which skill is needed. You don't have to invoke them explicitly.